Mei runs operations at a logistics firm and has budget for one agent project. Her shortlist holds a tracking-number lookup, a novel forecasting role nobody has ever performed, and the triage of damage claims that a clerk handles today from a claims database.

The Agent SDK workshop (anthropics/agent-sdk-workshop) offers three criteria for choosing. First, a human currently does the job, so you know what good output looks like. Second, the data exists somewhere the tools can reach, such as a doc, a database or an API. Third, there is a judgment call: the agent must weigh evidence and decide something, not just retrieve.

The lookup is pure retrieval, and the forecasting role has no human benchmark. Claims triage meets all three, and the workshop's advice for an idea that does so is to build it.